**Planning a roadmap around authorization and app extensions**

Helena is a product manager whose team depends on two Model Context Protocol (MCP) extensions, `ext-apps` and `ext-auth`. She keeps a spare engineer-week in every sprint in case either specification shifts without warning, and she would like predictable dates instead.

SEP-3392, "Extension Lifecycle" (created 2026-09-25), provides them. It classifies both `ext-apps` and `ext-auth` as Stable, and their specifications move to `specification/stable/`. `ext-auth` hosts several extensions, and each of them is classified as Stable.

From the SEP's Final status onward, changes to these published specifications wait for a core protocol revision, meaning a new release of the MCP core protocol. Helena can therefore schedule review work around core revisions. The promise covers extensions at the Stable stage; Beta ones such as `ext-tasks` may still make breaking changes with Extension Maintainer approval only.